**From Run to Report: How a Finding Moves Through Chainguard's Mythos Harness**

Chainguard, a software supply chain security company listed on Claude Marketplace, describes a service in which Mythos looks for vulnerabilities in customers' applications. The stages below follow Chainguard's own account.

1. **The run is isolated.** Each run gets its own microVM sandbox, a small virtual machine that separates the run from other systems. The sandbox is built from source on Chainguard OS. It has no network egress (outbound connections), holds no credentials, and has full audit logging. Chainguard states that customer source code never leaves its isolated environment.

2. **Mythos hunts.** Using Chainguard's harness, the setup in which the testing runs, Mythos looks for exploitable vulnerabilities in a live build of the customer's application.

3. **Findings are replayed.** Every finding is run again in a fresh, isolated environment "until it lands every time." Chainguard credits this step with eliminating false positives and security noise.

4. **Fixes are written.** For reproducible vulnerabilities, Chainguard builds remediation recommendations tailored to the customer's code. They span first-party code, which the customer wrote itself, and open source dependencies. Chainguard's stated aim is to give teams "a path to secure code, not a list of risks."

5. **A person signs off.** Before any fix or report reaches the customer, a Chainguard engineer reviews and approves it.